Overlaps, partner activity and warm paths can appear directly in a Claude chat once Claude has access to a user's partner and account data. The Claude marketplace listing for the Crossbeam plugin says this access is secure and attributes it to the Crossbeam MCP Server, which brings that data into the conversation.